**Telling required plugins from optional ones in a script**

Mei, a platform engineer, has a cleanup script that reports which Claude Code plugins a developer could remove. She maintains a hand-written list of company-mandated plugins to exclude, and the list keeps drifting out of date.

Claude Code 2.1.335 (December 3, 2026) added `requiredByOrganization` to the JSON output of the plugin listing, for plugins the organization requires. Her script can run the command below and read that field in place of the manual list:

```
claude plugin list --json
```

A second change in that release affects her rollouts. The managed settings approval dialog, which asks users to approve settings their organization manages, stopped showing when an organization only enables a plugin. The change was stated for that case alone, so Mei shouldn't promise developers that other managed settings changes will skip the dialog.